A five-person growth team talks all day in one Slack channel. The designer, two engineers, the analyst, and their manager each want to hand Claude jobs there and redirect it when priorities shift. For now the manager, Joelle, collects everyone's requests and relays them herself.

Joelle considered Claude Code Projects, which is in public beta on Pro, Max, Ultra, Team, and Enterprise plans. A project is one ongoing conversation where you tell Claude what needs doing and it starts a thread, a separate working session, for each task.

For her team, Claude Tag is the better fit. It is the option to choose over a project when several people give Claude work and steer it together in a Slack channel, which is how this team wants to operate.